# How to Set Up a Metrics Narrative in Claude Cowork

These steps prepare Claude Cowork for "Metrics deep-dive to narrative", a Claude Academy workflow for product teams listed at 10 minutes. It ends with a written account, plus charts, of what moved in a metric, why, and which ship was responsible.

**1. Add connectors.** A connector lets Claude work directly with one of your systems. Add one for each tool you want Claude to use, such as Amplitude or Databricks. You control the permissions and access. With Databricks connected, Claude queries the metrics tables directly, so the figures in the narrative are the figures on the dashboards.

**2. Collect the input files.** Drag these into a single folder on your machine:

- the CSV export from Amplitude or Mixpanel
- the changelog, if it is a flat file
- last week's narrative for comparison (optional)

**3. Point Claude at the folder.** This becomes the working folder. Claude reads its inputs there and writes the narrative and the chart images back to the same place.

**4. Create a project if the job is weekly.** A project made from the working folder keeps your metric definitions, instructions and memory attached.

**5. Send the prompt.**

```text
Find the anomaly in this week's activation funnel. Segment by plan, platform, and signup source until you've isolated the driver, check it against what shipped in the same window, and write the "what happened and why" narrative with the two charts that prove it.
```

When Claude finishes, open the working folder to read the narrative and view the charts.